Ad blockers, CSP rules and corporate proxies can block Zoom assets, so ruling them out is one check when a web app fails to join a meeting through the Zoom Meeting SDK. Another is HTTPS plus correct COOP/COEP headers, when required. A third is the `crossOriginIsolated` / SharedArrayBuffer requirement, relevant only if the features in use need it. The Zoom plugin's Meeting SDK reference lists these checks for "Join meeting failed", "Joining meeting timeout" and "Browser doesn't support gallery view".